**Why not `sed -i` on a plugin settings file**

If a hook is interrupted while rewriting a settings file in place, the file can end up corrupt. For that reason the plugin-dev plugin-settings reference marks this line as bad practice for Claude Code plugins:

```bash
sed -i "s/field: .*/field: $VALUE/" "$FILE"
```

The safer route has three steps: pick a temp file name, send the `sed` output there, and `mv` it onto the original.

```bash
TEMP_FILE="${FILE}.tmp.$$"
sed "s/^field: .*/field: $NEW_VALUE/" "$FILE" > "$TEMP_FILE"
mv "$TEMP_FILE" "$FILE"
```

The reference calls this temp file plus move approach an atomic update.